**Decision guide: choices to settle before writing a Claude app eval runner**

An eval runner loads test inputs, runs a Claude-powered app against each one, grades every output, and saves per-case results to disk. Four decisions shape it.

**What form should it take?** Follow the codebase and keep it simple.

| The repository has | Write the eval as |
|---|---|
| A `scripts/` directory of Click CLIs | Another Click CLI |
| pytest throughout | A pytest |

**Where should results go?** Starting from nothing, use the default, `.claude/hillclimb/<flow>/baseline/`, with `<flow>` standing for the app flow being measured. If the hillclimb loop is run later, it places `v1/`, `v2/` and so on beside `baseline/`. An existing layout that the team prefers can stay. Either way, each case needs its full transcript, `usage`, cost and grade, and all four must come from the same model call.

**Which attempt counts when a failed case is re-run?** This only arises if the runner can re-run failed cases, and then it needs an explicit answer covering which attempt's grade, transcript and usage are stored. Unless the eval's owner decides otherwise, score strictly per attempt: a case that passes only on its retry is a fail. Cost includes every attempt.

**What should the runner print at the end?** One summary line with the headline score and a confidence interval. The score alone does not show whether a result is meaningful, and the interval lets a developer separate signal from noise.